# Stop conditions in a Helm upgrade of an MCP tunnel

Two points in the regular upgrade of a Claude Enterprise MCP tunnel require an operator to halt if the output is wrong. The upgrade has five steps, repeated for each install of the tunnel stack: verify the release, rebuild self-built images, prepare the release, apply the change, and test with a tool call.

**First stop: verification.** No file changes until it passes. With cosign 3 or later, the script checks the signature and the provenance of each artifact, using digests from the MCP tunnel releases page:

```bash
(
  set -- \
    --certificate-identity-regexp '^https://github\.com/anthropics/(mcp-gateway|tunnel)/\.github/workflows/publish\.yml@refs/heads/main$' \
    --certificate-oidc-issuer https://token.actions.githubusercontent.com
  for REF in \
    us-docker.pkg.dev/anthropic-public-registry/charts/tunnel@<chart-digest> \
    us-docker.pkg.dev/anthropic-public-registry/images/tunnel-gateway@<gateway-digest> \
    us-docker.pkg.dev/anthropic-public-registry/images/tunnel-client@<client-digest>
  do
    cosign verify "$@" "$REF" > /dev/null &&
      cosign verify-attestation --type slsaprovenance1 "$@" "$REF" > /dev/null &&
      echo "Verified $REF" || exit 1
  done
)
```

Fewer than three `Verified` lines means the release isn't deployed. Three lines clear it for deployment by exactly these digests, and an organization that uses a private registry copies the release there.

**Second stop: the rendered chart.** From the directory that holds `values.yaml`, render the chart pinned by both version and digest:

```bash
helm template mcp-tunnel \
  oci://us-docker.pkg.dev/anthropic-public-registry/charts/tunnel:<chart-version>@<chart-digest> \
  -n mcp-tunnel \
  -f values.yaml > rendered.yaml
```

Read every `image` entry in `rendered.yaml`. Each needs a digest that was either verified or built for this release, such as an image rebuilt with a forward proxy's CA. A single entry with any other digest ends the upgrade at this step. This render must also never target a research preview install of chart 2 with chart 3.